**Anthropic Java SDK 2.39.0**

Version 2.39.0 of the Anthropic Java SDK, released on 2026-06-09, added support for the models claude-mythos-5 and claude-fable-5, with support for server-side fallbacks on refusal. Because some API providers do not support server-side fallbacks, the release also added client-side fallbacks middleware for those providers.